**Where do I list the agents my coordinator may delegate to in Terraform? Is it the same list that workflows use?**

There are two lists with an identical shape. In the Anthropic Terraform provider, both sit inside the `multiagent_20261001` object of a Managed Agents agent's `multiagent` argument. `subagents.enabled.predefined_agents` holds the agents your agent can delegate to, while `workflows.enabled.predefined_agents` holds the agents a workflow can use.

```hcl
multiagent = {
  multiagent_20261001 = {
    subagents = {
      enabled = {
        predefined_agents = [{ agent = { id = anthropic_beta_agent.researcher.id } }]
      }
    }
    workflows = {
      enabled = {
        predefined_agents = [{ agent = { id = anthropic_beta_agent.reporter.id } }]
      }
    }
  }
}
```

Here the agent can delegate to the researcher, and a workflow can use the reporter. `anthropic_beta_agent` calls a beta API.